**Q: So we've ended up with two accounting systems hooked up to Claude at once. When it closes the month, does it merge them or what?**

It does not merge them. The month-end-prep skill in Anthropic's Small Business plugin follows the rule "read both, total from one." Claude asks which ledger holds the books being closed and names it in the close packet as the source of record. Every total, and the reconciliation itself, runs against that named ledger. The second ledger is read only for what it uniquely holds, such as a bank feed the first one lacks or a bill register. The skill tells Claude never to reconcile against both ledgers and never to sum a figure across two, because doing so double-counts.